A trip has a start and an end, and each of them could be its own JSON object in a response from Claude structured outputs. The Claude Java SDK, which generates the schema from your classes, gives that shape when the outer class holds other classes as fields:

```java
static class Place {
    public String city;
}

static class Trip {
    public Place origin;
    public Place destination;
}
```

Output for `Trip` looks like `{"origin": {"city": "Lisbon"}, "destination": {"city": "Porto"}}`. Building a class from fields of other classes in this way is called composition.